**Our company pays for Claude Enterprise, and finance wants spend sorted by our internal accounting codes. Is there a feature for labeling projects?**

Yes, project tags, which are in beta. A project tag is a label that your Claude Enterprise organization attaches to a claude.ai project, for example `cost_code` set to `CC-4410`. You can reuse the codes that finance already works with, so you don't need a new scheme. Reports then group your Claude Enterprise usage and cost by project tag. You can also automate the labeling: the Admin API lets your own systems set the tags on projects.